**Using a folder inside the base folder for a repository on a Claude Code self-hosted runner**

Most folders inside the base folder can serve as a repository's folder on a self-hosted runner, provided the runner is at `--capacity 1`. With a higher capacity, choosing one there halts start-up, and another repository's session that overlaps one gets refused. Claude Code 2.1.329 introduced these rules on November 19, 2026, as a change to the `--repository-folder` option.